Entries of `initial_events` in a Claude Managed Agents session create request face the same per-event content rules as events posted to the send-events endpoint, the endpoint used to send events to an existing session. The consequence of a failure covers the whole request: if any single event is invalid, everything is rejected and no session is created, even when the other events are valid.